**Checklist: what a change freeze built on three wildcards leaves open**

During a launch week, an operator of Claude Platform on AWS denies `aws-external-anthropic:Create*`, `aws-external-anthropic:Update*` and `aws-external-anthropic:Delete*` in AWS IAM. Several routes that change state map to actions with other verbs. Go through these resources before calling the freeze complete.

- [ ] **Message batches.** `DeleteBatchInference` (`DELETE /v1/messages/batches/{id}`) is matched. `CancelBatchInference` (`POST /v1/messages/batches/{id}/cancel`) is not. Listing through `ListBatchInferences` (`GET /v1/messages/batches`) is unaffected.
- [ ] **Claude Managed Agents sessions.** The wildcards match `CreateSession` (`POST /v1/sessions`), `UpdateSession` (`POST /v1/sessions/{id}`) and `DeleteSession` (`DELETE /v1/sessions/{id}`). They miss `ArchiveSession` (`POST /v1/sessions/{id}/archive`).
- [ ] **Agents and workspaces.** Each has a dedicated archive action: `ArchiveAgent` for `POST /v1/agents/{id}/archive`, a CloudTrail Data event, and `ArchiveWorkspace` for `POST /v1/organizations/workspaces/{id}/archive`, a Management event. Neither name matches.
- [ ] **External keys.** Adding a key with `POST /v1/organizations/external_keys` takes `RegisterKey`, and `DELETE /v1/organizations/external_keys/{id}` takes `DisableKey`, so both remain outside the deny. The reads, `ListKeys` and `GetKey`, are untouched.
- [ ] **Telemetry destinations.** Six actions cover the write routes. The wildcards catch `CreateAccountTelemetryDestination`, `UpdateAccountTelemetryDestination` and `DeleteAccountTelemetryDestination`. Adding and removing workspaces stays possible until the remaining three are denied too.

Actions to add to the deny statement for these resources:

```text
aws-external-anthropic:CancelBatchInference
aws-external-anthropic:ArchiveSession
aws-external-anthropic:ArchiveAgent
aws-external-anthropic:ArchiveWorkspace
aws-external-anthropic:RegisterKey
aws-external-anthropic:DisableKey
aws-external-anthropic:TestAccountTelemetryDestination
aws-external-anthropic:AddTelemetryDestinationWorkspace
aws-external-anthropic:RemoveTelemetryDestinationWorkspace
```

The freeze also matches `CreateInference` (`POST /v1/messages`), so a principal under it cannot send messages.